**Q: What fields come back when I list EFS eligibility lists in Python, and do I have to write the lookup code myself?**

For Enterprise Frontier Safeguards (EFS) onboarding on Amazon Bedrock, each version that the beta list call returns exposes `version.id`, `version.file.size_bytes` and `version.file.sha256`:

```python
import anthropic

client = anthropic.Anthropic()

page = client.beta.user_profiles.eligibility_lists.list(
    policy="efs_edc_20261119",
    limit=1,
)

for version in page.data:
    print(version.id, version.file.size_bytes, version.file.sha256)
```

As for the lookup, your Anthropic account team has a script for finding an end customer (a customer to whom your platform serves Claude) in the list once you've downloaded it to your own systems. The same team is who you ask when the end customer doesn't appear on the list.